A homework-help service on the Claude API leans heavily on cached textbook chapters. When the team turned on US-only processing, its developer forecast a surcharge on fresh input and output alone, and the invoice came in above that forecast.

The gap comes from how data residency pricing works. On Claude 4.6 and later models, `inference_geo: "us"` applies a 1.1x multiplier to all token pricing categories, so cache writes (storing prompt content) and cache reads (retrieving it) rise along with input and output tokens. Per million tokens on Claude Sonnet 4.6, input goes from $3 to $3.30, output from $15 to $16.50, a 1-hour cache write from $6 to $6.60, and a cache read from $0.30 to $0.33.

Claude Haiku 5.5 charges higher prices for prompts over 100,000 tokens, and the 1.1x multiplier applies to those higher prices too. Global routing, the default, keeps standard pricing.